An MCP App is an interactive HTML interface that a Model Context Protocol (MCP) server returns and the host renders in the chat. One of its good fits is exploring complex data. When a user asks "show me sales by region," a text response might list numbers. An MCP App can render an interactive map on which the user clicks regions to drill down, hovers for details and toggles between metrics, all without additional prompts.